A screen may load slowly, fail, have nothing to show, or receive much more data than anyone planned for. Before an engineer implements a Claude Design prototype in Claude Code, ask Claude to design for those situations: the loading, error and empty states, plus the behavior with tiny and very large amounts of data. New states like these are requested in the conversation, and each can go on its own artboard next to the current screen.